When campaigns, ad sets, ad groups or individual ads start, stop or shift their spend sharply, a marketer needs to know which of those changes involve the most money. The Whatagraph Marketing plugin for Claude answers this with a view organized by client and ranked by the amount of spend at stake. On the plugin's Claude marketplace listing, the item that shows these ad account changes is named account-changes.